A car dealership's stock assistant has collected months of finished conversations, and its developer is afraid to clear them. Might the assistant's configuration, or the price lists uploaded for it, vanish too? To be safe, she has been planning a script that recreates everything afterward.

That script is unnecessary. In Claude Managed Agents (beta), agents, environments, skills, vaults and memory stores are independent resources, and deleting a session leaves them untouched. Files uploaded through the Files API, such as those price lists, are unaffected as well.

What does disappear, permanently, is the session's record, events and sandbox, plus any files the session itself produced. A comparison sheet the agent generated must be downloaded first. With the Python SDK, a session that isn't `running` is then removed like this:

```python
client.beta.sessions.delete(session.id)
```